Organization settings > Usage is where additional usage credits are purchased on a self-serve Claude Enterprise plan. Credits are the prepaid balance that the team's usage draws down. After setup, they can be bought at any time by Owners, Primary Owners, and custom roles with the Billing permission set to "Can manage".